**The fallback list of the Claude refusal fallback middleware**

The fallback list is an option of the beta client-side refusal fallback middleware in every Claude SDK that has it. It holds the entries to try, in order, after a refusal, and each entry has the shape of an entry in the `fallbacks` request parameter. There is no default list and no limit on length. An empty list turns the middleware off. Entries may name any model, but only the permitted fallback models qualify for credit: any other model answers at the normal price.